**Least-privilege host IAM for Claude Code self-hosted runners**

Least-privilege host IAM means that the compute identity attached to a runner host, such as an instance profile or a node service account, grants only what the runner itself needs. Sessions shouldn't inherit that identity. They obtain their own credentials through the operator's wrapper script. The practice is part of hardening Claude Code self-hosted environments, which are in public beta on Team and Enterprise plans.